**`filename:` and `content_type:` for in-memory uploads**

`filename:` and `content_type:` are the keyword arguments given to `Anthropic::FilePart.new` when the data to upload already lives in memory. In the Anthropic Ruby SDK, the content comes first, followed by the name and media type, and the part is passed as `file:` to the Claude Files API upload method:

```ruby
file = client.files.upload(
  file: Anthropic::FilePart.new(content, filename: "notes.txt", content_type: "text/plain")
)
```

The Files API is out of beta, so this runs without a beta header on SDK 1.64.0 or later.